**I'm a lawyer and have never written a line of code. My developer colleagues keep talking about handing work to Claude Code. Is there anything like that for people like me?**

There is, and it is called Claude Cowork. Claude Code is the agent that developers use in the command line to delegate tedious, time-intensive workflows. According to Anthropic's April 2026 article on deploying Claude Cowork, Cowork brings that same capability to the desktop for everyone else at a company. Lawyers are one of the roles Anthropic names, along with analysts, account executives and marketers, and it ends that list with "and more," so the roles named are examples and not a complete set.